**IAM Identity Center Settings page: values to record**

The IAM Identity Center **Settings** page is where an administrator notes four values for configuring devices that run Claude Desktop on 3P with Amazon Bedrock:

- AWS access portal URL, of the form `https://d-xxxxxxxxxx.awsapps.com/start` or a custom subdomain
- Identity Center region, where Identity Center is enabled, which may differ from the Amazon Bedrock region
- AWS account ID, the 12-digit ID of the account that the permission set was assigned to
- Permission set name